**Should I warn the on-call engineer about downtime before revoking a leaked connect token on our Claude Enterprise MCP tunnel?**

Tell them, but don't hold the revoke for it, because the Owner is meant to start immediately. There is an outage: each cluster or host that uses a revoked connect token disconnects until it gets a new one. To revoke, an Owner (the Owner or Primary Owner role) opens the tunnel's page, looks under **Connect tokens**, matches the leaked credential by its partial **Token** value, and selects **Revoke** in that token's three-dot menu. A leaked setup token is revoked the same way, under **Setup tokens**.